The `ppt-template` command is a slash command in the financial-analysis vertical plugin of Anthropic's GitHub repository anthropics/financial-services. Its definition is the file `plugins/vertical-plugins/financial-analysis/commands/ppt-template.md`, which carries the heading "PPT Template Creator Command". The command takes a PowerPoint template file provided by the user and creates from it a PPT template skill that is reusable and self-contained. The file's front matter describes it this way:

```yaml
description: Create a reusable PPT template skill from a PowerPoint template file
```